Server-executed tools are the Claude API approach for web search, the code sandbox and web fetch, available as `web_search`, `code_execution` and `web_fetch`. Anthropic handles execution. The application enables the tool in its request and reads the results instead of producing them, so it never constructs a `tool_result` block for these tools. The response includes `server_tool_use` blocks showing what ran.